**Q: I assume the data security text from Anthropic's clinical-trial-protocol skill only deals with electronic systems. Does paper get left out?**

Paper is covered too. Section 10.9 of the clinical-trial-protocol skill in anthropics/healthcare says physical source documents and regulatory documents are stored in locked cabinets, with access restricted to authorized site personnel.

For electronic systems, it calls for secure, password-protected servers and encryption during both storage and transmission. Access is role-based with unique user IDs. Audit trails are 21 CFR Part 11 compliant, logging all data entries, modifications and deletions with a user ID and timestamp. Regular automated backups and a disaster recovery plan are also part of the provisions.